Leaving the list of key administrators unselected does not lock a customer out of an AWS KMS key made for Claude customer-managed encryption keys (CMEK). The wizard step **Define key administrative permissions** is passed with nothing chosen, since the key policy already hands the AWS account full admin control. It does so by allowing `kms:*` on `"Resource": "*"` to `arn:aws:iam::<AWS_ACCOUNT_ID>:root`, in the statement whose `Sid` is `AccountRootAdmin`.